**Q: Listing a Managed Agents session's events only gave me part of the history. How do I get the rest, and when do I stop?**

The beta List Events endpoint in Claude Managed Agents, `GET /v1/sessions/{session_id}/events`, is paginated. Alongside `data`, the response includes `next_page`, a cursor for the following page. Pass that string back as the `page` query parameter and repeat until `next_page` is null, which means there are no more results. The cursor is opaque, so send it exactly as received instead of parsing it or building your own. In this example, `$NEXT_PAGE` holds the value from the previous response:

```bash
curl -G https://api.anthropic.com/v1/sessions/$SESSION_ID/events \
    --data-urlencode "page=$NEXT_PAGE" \
    -H 'anthropic-version: 2026-10-21' \
    -H 'anthropic-beta: managed-agents-2026-04-01' \
    -H "Authorization: Bearer $ANTHROPIC_API_KEY"
```